Section 9.4.6 of the clinical-trial-protocol skill, in Anthropic's life-sciences repository, has a separate branch for trials with no interim analyses. The protocol then states that there are no formal efficacy or futility analyses and that the study continues to full enrollment unless safety concerns arise. Safety monitoring still takes place: investigators do it continuously, and a DSMB (data and safety monitoring board) or SMC (safety monitoring committee) reviews aggregate data. The DSMB operates under a charter and may recommend termination.